**Q: I've dealt with the removed parameters in Claude's Python SDK v1.0. Is there anything that still exists but acts differently?**

Yes, two behaviors changed in the August 20, 2026 release. The first concerned the async client. Results obtained through `.with_raw_response` now had to be parsed with an `await`:

```python
parsed = await response.parse()
```

The second concerned `AnthropicBedrock`. Earlier versions defaulted to `us-east-1` when no AWS region was configured, while v1.0 raised an error in that situation. Any deployment that was silently relying on the old default needs a region configured before it upgrades. Neither change removes a name from the SDK, so a search for deleted parameters will not reveal them.